A first legal task for Claude should draw on the team's playbook and connected tools and be easy to check. An NDA review fits well. Pick an NDA the team negotiated recently, start a chat in the Claude project that holds the playbook, attach the counterparty's draft, and ask for a review against the team's positions. The result can then be compared with the team's own redline.